A former claims handler, now checking an agent's arithmetic for a software team, needs to work out by hand how much of a rental car bill gets paid. The claim comes from desk_agent, the eval in the anthropics/claude-cookbooks repository built on the manual of a fictional insurer, Acme Insurance.

Step 9.7 of that manual pays rental only if a rental endorsement is on the policy, so he confirms that first. He then counts payable days in calendar days, starting from the later of rental pickup and delivery to the shop, and ending at the earlier of rental return and repair completion or settlement. The manual's example is that May 3 to May 10 is 7 days. The daily rate is the lower of the billed rate and the daily limit. Finally, the result is capped at the aggregate limit.